The Screenshots row of the `build-mcp-app` skill's directory checklist (`mcp-server-dev` plugin) describes the images that go with a remote MCP app's submission to the Claude connector directory. There must be 3–5 of them, in PNG format, each at least 1000px wide. Every image is cropped to the app response only, and no prompt text may be in frame.